Customers of Tomás's pet supply store reach him in five different places. One uses the chat box on the site, another sends a WhatsApp message, a third writes on Instagram, and the rest use Messenger or email. He and his sister switch between apps all day and lose track of who answered whom.

The WooCommerce Customer Support by Chatway plugin, listed in the Claude marketplace, addresses this spread. According to its listing, the plugin lets users manage website live chat, WhatsApp Business, Instagram DMs, Facebook Messenger and email in one shared inbox. Those five channels match the ones Tomás is juggling.

For setup, the plugin includes a skill named `chatway-connect-channels`, which connects WhatsApp Business, Facebook Messenger, Instagram and email to a Chatway inbox and checks which of them are already connected.